`for message in runner:` is the loop that drives the tool runner returned by the beta method `client.beta.messages.tool_runner` in the Anthropic Python SDK. Every pass through the loop corresponds to one API request. If a response includes a call to one of the supplied tools, the runner calls that tool, and the result goes back to the model on the following pass.

```python
# get_weather is a @beta_tool function; client is Anthropic()
runner = client.beta.messages.tool_runner(
    max_tokens=1024,
    model="claude-opus-5-6",
    tools=[get_weather],
    messages=[{"role": "user", "content": "What is the weather in SF?"}],
)
for message in runner:
    print(message)
```